A manager who wants to see how much each member has spent so far this month finds that figure on Claude Enterprise in Organization settings under Usage, whereas Claude Console displays spend per day. Acceptance rate, daily active users and lines of code written appear in Claude Code usage analytics on either product. For pull requests created and code committed with Claude Code's help, Enterprise shows contribution metrics, and Console organizations obtain contribution metrics through the Claude Code Analytics API.